**Our marketplace repo has worked in Claude Code for ages, so I can just add it to claude.ai organization settings as is, correct?**

Don't assume so. Organization sync, which reads your repository when you add it in organization settings on claude.ai (Team or Enterprise plan), is stricter than Claude Code in two areas: the repository's visibility and the plugin source types it accepts. It also rejects any plugin that has a top-level `bin/` directory. A repository that works in Claude Code may therefore not pass. Before adding it in **Organization settings > Plugins & skills** (or **Plugins**, if your organization settings list **Policy** as its own page), check the repository and its plugin sources against the organization sync rules, and look for a top-level `bin/` directory in each plugin.